**Shouldn't I hand our Owner every CA fingerprint the retired cluster had? It's gone, so its certificates are garbage. (Claude Enterprise MCP tunnel)**

That could cut off the installs you're keeping. Take the departing install's certificate authority (CA) fingerprints and strike out two kinds: any that you recorded for a remaining install or added host, and any new CA that one of them still has to move to. Only what's left goes to the Owner, who matches those fingerprints and revokes them under **Certificates**. For example, if two clusters share your own CA, that CA stays when one cluster leaves. The stakes are high because a revoked CA makes requests fail immediately on any install that still uses it, until an Owner adds it again or you replace it.